**Pending payment disputes and Claude refunds**

A pending dispute with your bank over a Claude payment blocks a refund from the Claude Support team. The team can't process refunds during pending disputes, because the disputed funds are pulled back immediately. You have two choices. One is to continue working with your bank until the dispute is resolved. The other is to withdraw the bank dispute, which allows the team to process a refund.